# How to Check Input Before a Claude Code Plugin Command Does Its Work

The command-development reference in the plugin-dev plugin (`plugin-features-reference.md`, in anthropics/claude-plugins-official) says a plugin's slash commands should validate inputs before processing them. The steps below apply that guidance. In a command file, `$1` is the first positional argument, `` !`...` `` runs bash, and `@` references a file.

**Step 1: Pick an approach.** Three are named: bash validation using grep or test, inline validation written in the prompt, and script-based validation.

**Step 2: Restrict the argument to allowed values.** The reference's deployment example pipes the argument through `grep` and prints `INVALID` when it is not on the list. A `$IF` block in the prompt then spells out both outcomes.

```markdown
Validate environment: !`echo "$1" | grep -E "^(dev|staging|prod)$" || echo "INVALID"`

$IF($1 in [dev, staging, prod],
  Deploy to $1 environment using validated configuration,
  ERROR: Invalid environment '$1'. Must be one of: dev, staging, prod
)
```

The error branch names the rejected value and lists the acceptable ones.

**Step 3: Confirm that a file argument exists.** When the argument is a path, run `test -f` ahead of the file reference.

```markdown
Check file: !`test -f $1 && echo "EXISTS" || echo "MISSING"`

Process configuration if file exists: @$1

If file doesn't exist, explain:
- Expected location
- Required format
- How to create it
```

**Step 4: Put the checks early.** Under "Validate inputs early," the reference's best practices list three checks: that required arguments are present, that files exist, and that arguments have valid formats.

**Step 5: Anchor internal paths.** If validation or later work uses the plugin's own files, reach them through `${CLAUDE_PLUGIN_ROOT}`, the variable that resolves to the plugin directory's absolute path. The reference asks for it on all plugin-internal paths, covering scripts, templates, configuration and resources.